The common 16:9 PowerPoint slide measures 12192000 EMUs in width and 6858000 EMUs in height, according to the PowerPoint XML reference of the pitch-deck skill in the Pitch Agent plugin (anthropics/financial-services repository). EMUs are the units PowerPoint OOXML uses for positions and sizes, with 914400 to the inch. Expressed in inches, the reference gives the width as 13.333 and the height as 7.5.